**Which other companies handle our data when we use Claude Team, and how would we hear if Anthropic added one?**

For Claude Team and Enterprise plans, Anthropic publishes a list of the sub-processors it uses, meaning outside vendors for cloud hosting, support, billing and similar services. Changes are posted to the Anthropic Trust Center, and Anthropic gives advance notice of new sub-processors under its Data Processing Addendum. To follow updates without checking by hand, subscribe to the Trust Center news feed. If your executive director, board or legal counsel asks who else touches the organization's data, point them to the published sub-processor list for the current vendors and to the Data Processing Addendum for the notice terms.